The EU Cyber Resilience Act (CRA) sets short deadlines for the reports that the Linux Foundation CRA steward makes about an actively exploited vulnerability or severe incident in the Model Context Protocol (MCP) project. They start with an early warning within 24 hours and a fuller notification within 72 hours. If there is an advisory, it records when the project first learned of the problem and when the steward was notified.